**Q: Why did the visible replies and tool usage shift when all I touched was Claude's effort setting? I thought it only governed reasoning.**

Effort on the Claude API has a wider reach than thinking. It sets how many tokens the model spends overall, and that covers three things: thinking, text and tool calls. A change in reply text or tool activity after an effort change is therefore within what the setting does. How the spending divides among the three differs by model, so a split you observed on one Claude model may not carry over to another. Sweep the levels on your eval for the model you actually run, and watch quality as well as seconds.